Wind closes a chairlift at a ski resort, and the guest chat has to stop suggesting it. The backend pushes a `role: "system"` notice onto `messages` the moment the closure arrives. Some requests to Claude Sonnet 5.5 succeed and others return a 400 error.

The difference is the turn that comes just before the notice. In the Messages API, a mid-conversation system message that carries content (`text`, `tool_addition` or `tool_removal` blocks) must directly follow one of two things. One is a `user` turn, and a turn made of `tool_result` blocks counts. The other is an `assistant` turn that ends in a server tool result. After an ordinary assistant reply, the request is rejected.

Holding the notice until the guest's next message fixes it:

```json
[
  {"role": "user", "content": "Fastest way to the summit?"},
  {"role": "system", "content": "The north chairlift is closed."}
]
```